MongoDB 8.0 is the minimum version for the hybrid search pattern, which blends vector and full-text results, in the Claude Cookbook's fraud-review recipe for Claude Managed Agents. The recipe stated in June 2026 that all current MongoDB Atlas clusters met this minimum, including free M0 clusters. The version floor exists because hybrid search there runs on the native `$rankFusion` stage, which requires 8.0+.